When a pager goes off, an incident-triage agent checks the alert, then the service owner, then recent deploys, then each log file, returning to the Claude API after every step. On-call engineers wait through about twenty model calls.

For a multi-turn agent, the number of calls is often the dominant latency term, because each call pays its own time to first token (TTFT), the wait before output begins. Agent-loop efficiency means fewer calls and calls that overlap:

- Prefetch predictable lookups, such as the alert details, and put the results in the first user turn. This adds input tokens to the remaining calls.
- Return more per call, with tools that accept several IDs at once.
- Run parallel tool calls concurrently and return every result in a single user message. Tools with side effects or ordering requirements may need to stay sequential.

Each change still gets checked on the eval.